**Can I pull a stored credential back out of a Claude Tag Bundle?**

*I lost track of a token that we put in a Bundle. My Enterprise Admin key has `read:claude_tag`, so which endpoint gives me the value?*

None of them. The Claude Tag API has no endpoint that returns a credential's secret, so having the read scope doesn't help. A Bundle is a named set of access for Claude in Slack, and credentials for outside services can be part of it. The API lets you change a Bundle's credentials, but it won't hand the secret back to you. You'll need to get the token from somewhere other than the Bundle. The Claude Tag API is in beta and available to Claude Enterprise organizations only.